Waiting for tomorrow's scheduled run isn't an option for the developer of a ferry reservation system, whose Claude Enterprise MCP tunnel has an expired server certificate. The tunnel is installed with Helm, and its setup component issues the certificate.

A one-off Job created from the `mcp-tunnel-cert-renew` CronJob renews it now. If the last setup run failed, setup must run again first. Then:

```bash
kubectl -n mcp-tunnel create job renew-now --from=cronjob/mcp-tunnel-cert-renew
kubectl -n mcp-tunnel wait --for=condition=complete job/renew-now --timeout=120s
kubectl -n mcp-tunnel logs job/renew-now
kubectl -n mcp-tunnel delete job renew-now
```

An install with another name uses that name in place of `mcp-tunnel`. To put the new certificate in use, the developer deletes each pod that is still in `Init`, which makes it restart. These steps don't apply when the organization issues the certificate itself.